The only in-house lawyer at a small manufacturer has found many clauses he dislikes in a large software vendor's standard subscription contract, and he is tempted to contest all of them. The saas-msa-review skill, which reviews SaaS subscription agreements in the commercial-legal plugin of Anthropic's claude-for-legal repository, advises selectivity. In its words, "SaaS vendors, especially large ones, negotiate their paper about as willingly as airlines negotiate ticket terms." For that reason it tells Claude to pick battles according to the team's playbook, meaning the negotiating positions the team has recorded. Those are found in the `SaaS positions` section of `~/.claude/plugins/config/claude-for-legal/commercial-legal/CLAUDE.md`, and they determine which of his objections are worth pressing.